Optimizing prompt and output length is a latency technique for the Claude API. It means minimizing the number of tokens in both the input prompt and the expected output while still maintaining high performance. The fewer tokens the model has to process and generate, the faster the response. Finding the right balance among prompt clarity, output quality and token count might take some experimentation.